**I spotted the Tableau plugin in the Claude marketplace and assumed Anthropic wrote it, since it has an Anthropic label on it. Is that right?**

No, the maker is Salesforce, Inc. The marketplace page for the Tableau plugin says "Made by Salesforce, Inc." The label you noticed is a separate mark, and it reads "Anthropic verified." The two lines give different information: one names Salesforce, Inc. as the company that made the plugin, and the other shows that the listing is marked as verified by Anthropic. The plugin they describe is the one for exploring Tableau content and generating or modifying Tableau workbooks through the hosted Tableau MCP server.